**Anthropic-managed storage and the order of an EFS bucket switch**

Anthropic-managed storage is where new Sealed Safety Data can end up if you take the old customer-owned Amazon S3 bucket off a workspace before choosing its replacement. This applies to bucket changes under Enterprise Frontier Safeguards (EFS), which is in beta. The correct order has no removal step on the workspace: leave the old bucket in place, select the new bucket under **Sealed Safety Data storage** in the Claude Console, and save.